**Shaping a member listing in the Claude API**

Narrowing or paging through an organization's member list involves three kinds of control: filtering, page size and position. Filtering is done with `email` or `roles[]`, page size with `limit`, and position with `after_id` or `before_id`. None of the five is required. Together they make up the query parameters accepted by List Users, the beta Claude API endpoint at `GET /v1/organizations/users`.